**I already have my own tool called `wait`. Does that count?**

Our agent has long had a custom `wait` tool that sleeps. We're adopting async tools on the Claude Messages API, and I'd like to reuse it instead of declaring another one.

A custom tool named `wait` isn't treated as the async tools wait tool, so it won't satisfy the rule that a request with running or late results must declare one. You also can't list both in `tools`. The built-in entry's name is always `wait`, which means that your tool is the one to rename. After giving it another name, add this entry:

```json
{ "type": "wait_20261101", "name": "wait", "max_wait_seconds": 600 }
```

`max_wait_seconds` is optional here. The feature requires Claude Opus 4.8 or a newer model.